How does a sailing-club chatbot tell a finished answer from a request to run its weather function? Its author had been scanning Claude's text for phrases like "I'll check", which misfires constantly.

The Claude API marks the request structurally. When Claude calls a client tool (one that your code runs), the response's `stop_reason` is `tool_use`, and `content` holds one or more `tool_use` blocks:

```json
{
  "type": "tool_use",
  "id": "toolu_01A09q90qw90lq917835lq9",
  "name": "get_weather",
  "input": { "location": "San Francisco, CA", "unit": "celsius" }
}
```

`name` says which tool to run. `input` is an object that conforms to the tool's `input_schema`, so it supplies the arguments. `id` uniquely identifies this block, and the bot keeps it to match the result to the call later. A text block can sit beside the call in the same response, so the bot checks `stop_reason` and block types instead of wording.